The required check `review-crew / people` is never set by the pull request review crew (`pr-review-crew`, anthropics/claude-quickstarts) on pull requests it skips, namely Dependabot's and those from forks, and the recount job skips them too. Merging them takes an admin or a ruleset exception for those authors. One gap remains while GitHub Actions is the check's source: a fork can pass the check with a job of that name in a workflow in its own commits, unless your Actions settings hold its runs for approval. The hard gate, `gate.yml` with your own GitHub App, stops that.